A night-shift nurse gets home at eight in the morning to a nearly empty fridge. She already uses Claude and wonders whether there is something she can add to it for getting food brought to her door, since she is too tired to go to a store.

The Claude marketplace has a plugin for this: Instacart. A plugin is an add-on that a person can add to Claude, and Instacart's listing describes this one as "Groceries and more delivered as fast as 30 minutes." The wording matters to her plan. "As fast as 30 minutes" is the listing's claim about how quick delivery can be, and "groceries and more" means the description reaches beyond groceries alone.

To get it, she opens the Instacart listing at claude.com/marketplace/plugins/instacart and selects "Add to Claude", which opens in a new tab.